**We have discounted Claude pricing, and my boss wants to see what the discount saves us. Is that visible anywhere in the API?**

Yes, on `GET /v1/organizations/analytics/cost` in the Usage and Cost Analytics API (beta). Every row has `list_amount`, the cost at list prices, and `amount`, the cost after discounts. Compare the two.

Mind the units: both are decimal strings in cents with six decimal places, and `currency` is always `"USD"`. A row with `"list_amount": "51600.000000"` and `"amount": "41280.000000"` means $516.00 at list prices and $412.80 after discounts, a difference of $103.20. Credits play no part in that gap, because `amount` is measured before any credits are applied.